Building a university's exam timetable is a hard puzzle, and a scheduling agent on the Claude API may reason for many minutes before its next step. Each request begins with the same bulky list of courses and rooms. The developer finds that this list hits the cache after short steps and misses after the long ones.

The misses come from the cache's lifetime. A task with long thinking can outlast the 5-minute prompt cache, so the cached content is no longer available when the following request arrives. The 1-hour cache duration fits this workload, because it keeps hits across such tasks.

A longer duration addresses only expiry. The agent should also hold the thinking type, the budget and the top-level effort steady, planning as if any change to them invalidates the whole cache.